To begin a Claude Code session with automatic workflow orchestration active from the first prompt, and with the effort level at `xhigh`, a single launch option does both. In such a session Claude decides which tasks warrant a dynamic workflow, meaning a script that runs many subagents, so requests use more tokens and take longer than they would without one. The orchestration setting is called ultracode, and the command that starts Claude Code this way is `claude --effort ultracode`.